A customer support platform starts each ticket on Claude Sonnet 5.6 and escalates hard ones to a Claude Opus model. With Claude Opus 5.5 as the escalation target, the developer has been pasting a hand-built recap into the conversation, because the earlier reasoning doesn't come along.

Escalating to Claude Opus 5.6 addresses this. Thinking blocks are the parts of a response that carry a model's reasoning, and Claude Opus 5.6 reads those produced by Claude Sonnet 5.6, Claude Fable 5.2, and Claude Mythos 5.2. Claude Opus 5.5 can't read blocks from those three models. A conversation that moves to Claude Opus 5.6 from any of them, or from Claude Opus 5.5, keeps its reasoning. The developer sends the ticket's history, thinking blocks included, to `claude-opus-5-6`. The blocks of Claude Opus 5.6 itself don't carry over to other models.